Lucía freelances for several clients. In one throwaway project she lowered the number of days that Claude Code keeps old sessions, and she counted on that to tidy up sessions from her other projects as well. After updating, those other sessions are kept longer than she expected.

The setting is `cleanupPeriodDays`, which controls how long sessions are kept. Claude Code 2.1.361 (January 6, 2027) changed a shorter `cleanupPeriodDays` in a project's settings so that it no longer shortens how long other projects' sessions are kept.

If Lucía wants the shorter period for all her projects, she sets `cleanupPeriodDays` in `~/.claude/settings.json`. If she would rather leave her client sessions unaffected, she leaves the short value in the throwaway project's settings.